# Decision guide: do you need partial messages in the Claude Agent SDK?

The Claude Agent SDK can deliver Claude's output in finished blocks or in pieces. The choice comes down to one option: `include_partial_messages` in Python's `ClaudeAgentOptions`, or `includePartialMessages` in the TypeScript `options`.

**Leave it off when whole blocks are enough.** By default the SDK waits until Claude has finished a non-empty content block, such as a text block or a tool call, and then yields a complete `AssistantMessage` for it. In this mode you receive every message type except `StreamEvent`. The common ones are:

- `SystemMessage`, for session initialization
- `AssistantMessage`, for complete content blocks
- `ResultMessage`, for the final result
- a compact boundary message, which marks where conversation history was compacted; TypeScript names it `SDKCompactBoundaryMessage`, and Python sends a `SystemMessage` with subtype `"compact_boundary"`

A script that logs finished answers or reacts to compaction already has what it needs.

**Turn it on when you want updates during generation.** Setting the option to true adds `StreamEvent` messages that carry raw API events as they arrive. They come in addition to `AssistantMessage` and `ResultMessage`, so nothing is lost. A chat view that shows text as it is produced needs this mode.

**Don't turn it on to watch subagents token by token.** Stream events cover the main session alone, and token-level deltas from subagents are not forwarded. On a stream event, `parent_tool_use_id` is always `None` in Python and `null` in TypeScript. To tell which output came from a subagent, read the complete messages, which carry `parent_tool_use_id`.